# Troubleshooting: developers are blocked by spend limits on a Claude apps gateway

**A developer sees a `429 billing_error` and does not know what to do next.** A Claude apps gateway returns this error to a developer blocked by a spend limit. With `admin.blocked_message` unset in `gateway.yaml`, only the default message is sent. Set the field and write the complete instruction, such as a URL or a Slack channel, because the text is appended verbatim:

```yaml
admin:
  blocked_message: request an increase at https://go.example.com/claude-limits
```

**The developer hit a lower cap than expected.** Check whether they belong to more than one group with a cap. `admin.group_limit_mode` defaults to `min`, which enforces the most restrictive of those caps, while `max` enforces the least restrictive. The `/effective` admin endpoint uses the same setting as enforcement, so it applies the same rule when you read it.

**One group's pooled budget ran out, yet a member's requests still succeed.** A pooled budget is one monthly limit shared by a whole group. For a developer in several such groups, the gateway counts each request against the first budget that still has spend below its limit. Refusal happens when every one of that developer's budgets is used up.

**Everyone is blocked at once.** Check Postgres and the `enforcement` block, which controls spend-limit checks when the store is unavailable:

```yaml
enforcement:
  fail_closed_on_error: true
```

With `true`, the gateway fails closed. Over-cap developers are blocked, but so is everybody else while the store is unreachable. This value requires an `admin:` block.

**Requests went through during a Postgres outage.** This is the default behavior. `fail_closed_on_error` is `false` unless set, so spend enforcement fails open and inference stays up.